Seeing `Apply complete!` and a list of outputs that includes a bucket name, a region, and a KMS key ARN means that your AWS resources for Sealed Safety Data were created. Getting there takes the AWS provider at version 5 or 6 and a Terraform release of 1.5 or newer. Those are the requirements of the Terraform file that the Claude Console supplies for customer-owned storage on Amazon S3, a feature of Enterprise Frontier Safeguards, which is in beta.